# Decision guide: four accept-side vendors for MCP Enterprise-Managed Authorization

An MCP server supports Enterprise-Managed Authorization by using an authorization server that accepts ID-JAGs (Identity Assertion JWT Authorization Grants) from a company's identity provider (IdP). Auth0, Scalekit, Stytch and WorkOS AuthKit are all documented for that accepting role. They differ in release status and in what unlocks the feature. "Early access" means gated by plan, environment or request. "Available" means a production release with no pre-release label.

**Is a pre-release feature ruled out?** Of these four, Stytch is the one marked Available. In a Stytch B2B project, Connected Apps trade an ID-JAG from an external workforce IdP for a Stytch access token, using the JWT bearer grant.

**Is the server on Auth0?** Check the plan first. Cross App Access for Resource Apps is in early access on the Enterprise, B2B Pro and B2B Essential plans. The ID-JAGs that Auth0 validates come from an external enterprise connection, either OIDC or SAML.

**Is the server on Scalekit?** Early access is tied to the Enterprise plan, and Scalekit turns on Cross App Access (XAA) for a workspace when asked.

**Is the server on WorkOS AuthKit?** WorkOS switches on Cross App Access, also in early access, one environment at a time on request. Once it is on, the server code needs no changes. Standalone MCP Auth is the exception, because the feature is not supported with it.

| Vendor | Status | Condition |
| - | - | - |
| Stytch | Available | Connected Apps in B2B projects |
| Auth0 | Early access | Enterprise, B2B Pro or B2B Essential |
| Scalekit | Early access | Enterprise plan, per workspace |
| WorkOS AuthKit | Early access | Per environment |